To place protected health information (PHI) workloads, a company first learns what its Business Associate Agreement (BAA) covers, using the HIPAA Implementation Guide (https://trust.anthropic.com/resources). Coverage that depends on Legacy Zero Data Retention (ZDR) points to the Legacy ZDR workspace, whose organization must not carry the no-PHI record, the confirmation Anthropic keeps that an organization processes no PHI. In the other cases, with or without Legacy ZDR, PHI goes to a separate organization that has HIPAA readiness on. These placements apply when adopting the Enterprise Frontier Safeguards (EFS) beta on Claude Platform.